A product manager at a small online shop uses Microsoft Clarity and wonders whether her AI assistant could reach her project's numbers and recorded sessions directly. She would also like it to be able to consult the product's documentation.

The Claude marketplace lists a plugin called Microsoft Clarity that fits this question. It is described as an "MCP Server for Microsoft Clarity". According to its listing, the extension enables integration between AI systems and Microsoft Clarity, and it provides access to three things: project analytics, documentation and session recordings. Those are the same three kinds of material she had in mind.

To get it, she opens the listing at https://claude.com/marketplace/plugins/microsoft-clarity and selects "Add to Claude", a link that opens in a new tab.